**Design note: cost lines that token counts miss on the Claude API**

Our cost estimate for the Claude API integration multiplied token counts by standard rates. That method is blind to two items, so the profile now lists each separately.

The first is price modifiers. A request can set `speed`, `inference_geo` or another parameter that is billed at a premium over the standard rate. A token total carries no sign of such a setting. We search the request-building code for these parameters and take the rates from Anthropic's pricing page.

The second is refusals. A response can end with `stop_reason: "refusal"`, and some refusals are billed. Token counts alone do not show this cost either. When a meaningful share of responses end this way, we size them as a line item of their own.

Findings like the price modifiers are why we read code even though our organization holds a credential for the Usage and Cost Analytics API, which reports usage and cost. The reports give measured totals, while the code supplies structural facts that no usage report contains. A team without that credential, or with traffic on a cloud platform outside the reports' coverage, would rely on the code reading for its estimate.

While in the code we also record latency tolerance, which is a fact about how the product is used. For each call path we note whether a user is waiting on every response or whether some of the work could go through batch processing. That note determines which traffic is a candidate for batching.